With an AWS access key ID, secret access key, session token, region and workspace ID in shell variables, a developer can list a Managed Agents agent's versions (beta) using SigV4 signing in curl:

```bash
curl https://aws-external-anthropic.$AWS_REGION.api.aws/v1/agents/$AGENT_ID/versions \
    -H 'anthropic-version: 2026-10-21' \
    -H 'anthropic-beta: managed-agents-2026-04-01' \
    --aws-sigv4 "aws:amz:$AWS_REGION:aws-external-anthropic" \
    --user "$AWS_ACCESS_KEY_ID:$AWS_SECRET_ACCESS_KEY" \
    -H "x-amz-security-token: $AWS_SESSION_TOKEN" \
    -H "anthropic-workspace-id: $ANTHROPIC_AWS_WORKSPACE_ID"
```

The region occurs in both the hostname and the signing string. This is the List Agent Versions request on Claude Platform on AWS.